`CustomID` appears twice in a Claude Message Batches workflow with the Anthropic C# SDK: it is set on each request when the batch is created, and it returns on each result as `item.CustomID`. The returned value names the request that a result belongs to. This link matters because `ResultsStreaming` can deliver results in any order.

```csharp
await foreach (var item in client.Messages.Batches.ResultsStreaming(batch.ID))
{
    Console.WriteLine($"Result for request {item.CustomID}");
}
```